Tool output can't be screened at the moment Claude requests a tool under Inference hooks, which Claude Enterprise organizations alone can use. The AI security server sees output only in a later prompt frame, when it goes back to Claude: usually a `tool_result` block, possibly `text` within a `user` message for Claude Code and Cowork results that land during other work, and sometimes a placeholder or nothing. The earlier request holds arguments only, may leave calls out, and isn't sent when every call is left out. That request is the tool call frame.